**How to plan AI coding work the CodeRabbit way**

These steps follow the approach of CodeRabbit, an AI code review platform, as described in Anthropic's May 27, 2026 article on its Claude-based planning system.

1. **Define the outcome.** Write explicit specifications for the AI, and also define what you want in the MPP, the maximum possible product.
2. **Expose assumptions.** Ask Claude what is missing, and whether any parts of the plan are implicit assumptions rather than explicit specifications.
3. **Look for forgotten cases.** Have Claude help identify workflows and edge cases you may not have accounted for.
4. **Review as a team.** CodeRabbit's system outputs a collaborative product requirements document (PRD) created with full context. Stakeholders across the team validate it, and it is reviewed before implementation starts.
5. **Hand off.** Claude Code takes the PRD and generates a fine-grained implementation plan from it.
6. **Keep the record.** Save and reuse a chronicle of planning artifacts so you can confirm before rollout that output matches intent. A shared plan that captures decisions and their reasons also cuts rework and helps onboard new engineers.
7. **Measure the result.** CodeRabbit checked whether generated code worked, whether it included extra scope, and how many tokens it used. Running a task both with and without planning isolated the planning step's value.

Anthropic's article noted that many decisions once raised in code review now happen earlier, in planning. David Loker, CodeRabbit's VP of AI, described the result as a team-wide planning system where "the plan itself becomes a quality gate," and claimed that a strong plan yields much better code.